A manuscript-analysis tool loads whole novels into a single request. When it was built on Claude Opus 4.6, the developer added a special header to every call for those very long inputs. Now that he is switching to Claude Opus 5.6, he is unsure whether to keep it.

He should delete it. The context window, the amount of content the model can work with in a request, is 1M tokens on Claude Opus 5.6. The model serves that full size with no beta header.

The recommendation covers Messages API code migrating from either Claude Opus 4.7 or Claude Opus 4.6: remove any beta header that was sent for the 1M token window. He searches his client setup for that header and drops it.